# Support thread: "Two agents, two different rejections"

**Developer:** We run two agents on Claude Managed Agents (beta) and send each a `system.message` event when a customer's plan changes. Agent A rejects it every time with `model_does_not_support_mid_conversation_system`. Agent B usually accepts it but sometimes rejects it. Is this one bug?

**Support engineer:** These are separate causes. Agent A's validation error means its primary model can't take system messages mid-conversation. Look the model up in the Managed Agents row of "Availability of mid-conversation system messages" in the documentation.

**Developer:** Agent A has subagents. Could one of their models be triggering it?

**Support engineer:** No. The event is delivered to the primary thread alone, so the API never checks subagent models. Changing a subagent's model won't affect this error.

**Developer:** And Agent B?

**Support engineer:** What was the session doing at the moment of each rejection?

**Developer:** It was idle, with the stop reason `requires_action`. It was waiting on the result of one of our custom tools.

**Support engineer:** That explains it. While tool events are pending, the API refuses a `system.message` that arrives on its own, and it also refuses one sent with a `user.message`, until you resolve those events. Send the tool result and the system message in one request, with the tool result first.

**Developer:** Is there any case where the user message pairing works during that pause?

**Support engineer:** One. A session with async tools, where the agent calls tools from scripts it writes, can accept a `user.message` followed by a `system.message`. A standalone `system.message` is still rejected there.